**The test split's job**

The test split supplies the headline score in eval hill-climbing on a Claude-powered app, while the train split supplies the cases that get analyzed. Test can do this job only while it remains held out, meaning that its transcripts stay unopened and its case content has no influence on any proposed change. That separation is the only thing standing between a real improvement and an overfit one.